**Q: My breakpoint in `onAuthenticationReturn()` never gets hit. That points at the message loop and not at my handler code, right?**

Yes, that is how the partner-built Zoom plugin for Claude reads it. Its troubleshooting checklist for the Zoom Meeting SDK on Windows (v6.7.2.26830) suggests breakpoints in `onAuthenticationReturn()` and `onMeetingStatusChanged()` to verify that callbacks are being called. Breakpoints that are never hit indicate a message loop issue. Breakpoints that are hit while the code is wrong indicate a logic issue.

The checklist also suggests adding debug output inside a callback, for example printing the `AuthResult ret` code:

```cpp
void AuthServiceEventListener::onAuthenticationReturn(AuthResult ret) {
    std::cout << "[DEBUG] onAuthenticationReturn called! Code: " << ret << std::endl;
    // Your logic here
}
```